Two hours is the default lifetime of a signature in the Zoom Meeting SDK for Web, and one that has run past it needs regenerating. Expiry is one of four reasons a join can fail over its signature, as set out in the troubleshooting guide of the partner-built Zoom plugin in anthropics/knowledge-work-plugins. The others are an incorrect SDK Secret (checked under Zoom Marketplace > App > App Credentials), a missing appKey prefix on v5.0.0+, and use of the wrong signing algorithm. All four surface as Error 3712, "Signature is invalid".